To find a repository's OIDC subject and its numeric IDs, query the GitHub API with `gh`. Reading `.sub_claim_prefix` from the OIDC customization endpoint returns the subject; reading `.owner.id` and `.id` from the repository endpoint returns the owner ID and then the repository ID.

```bash
gh api repos/OWNER/REPO/actions/oidc/customization/sub --jq .sub_claim_prefix
gh api repos/OWNER/REPO --jq '.owner.id, .id'
```

Both workload identity federation and the cloud providers require these values when they are set up for the Claude Security Plugin's GitHub Action.